**Q: If my bot tries to send a really long reply, the Zoom plugin's chatbot example throws an error, doesn't it?**

The `sanitizeMessage` helper doesn't throw on long text; it cuts the text short. In the chatbot example of the partner-built Zoom plugin for Claude (anthropics/knowledge-work-plugins), this helper enforces a 4096-character message limit by truncating. If the input isn't a string, it returns an empty string. Otherwise it trims surrounding whitespace, removes control characters with a regular expression, and keeps only the first 4096 characters:

```javascript
function sanitizeMessage(message) {
  if (typeof message !== 'string') return '';
  return message
    .trim()
    .replace(/[\x00-\x1F\x7F]/g, '')
    .substring(0, 4096);
}
```

The example's `sendTextMessage` and `sendMessageWithButtons` helpers pass their message text through it before sending.